**One of our services is still on Ruby 3.1. Any 3.x release should be fine for the `anthropic` gem, right?**

No. The minimum for the Anthropic SDK for Ruby is Ruby 3.2.0, and 3.1 falls below that line. The requirement is written as "Ruby 3.2.0+", which means 3.2.0 itself qualifies, along with anything newer, while 3.0 and 3.1 do not. To call the Claude API from that service with the SDK, move it to Ruby 3.2.0 or a later version first, and then add `gem "anthropic", "~> 2.25.0"` to its Gemfile.